Two values of a federation rule's `oauth_scope`, namely `workspace:developer` and `workspace:inference`, mark rules that can be managed with an OAuth token. A rule set to some other scope may call for a Console session instead. This limit applies to the Claude API's Add Federation Rule Workspace endpoint (beta, `POST /v1/organizations/federation_rules/{federation_rule_id}/workspaces`), which enables a workload identity federation rule for a workspace using an `org:admin` OAuth access token.